**Getting back a document an agent wrote**

Suppose a coordinator agent has saved its finished proposal to `/mnt/session/outputs/proposal.md` and the calling program wants the text. In Claude Managed Agents (beta), a file produced with the `write` tool can be pulled from the session's event log, because the call's input includes both the path and the content. The Python SDK lists the log through `client.beta.sessions.events.list`, and the record to look for is the `agent.tool_use` event whose `name` is `"write"`.

```python
def written_file(session_id, filename):
    events = client.beta.sessions.events.list(
        session_id, limit=1000, betas=["managed-agents-2026-04-01"]
    )
    for ev in events:
        if ev.type == "agent.tool_use" and ev.name == "write":
            if ev.input["file_path"].endswith(filename):
                return ev.input["content"]
    return ""

proposal = written_file(session.id, "proposal.md")
```